**Is fallback credit limited to the API's built-in retry?**

*I assumed fallback credit came only with server-side fallback. Our gateway catches Claude Opus 5.6 refusals and resends them with our own logic, so are we left out?*

You aren't left out; your setup is the case it is meant for. Fallback credit is a beta feature for developers who write the retry themselves after Claude Opus 5.6 returns `stop_reason: "refusal"`. It covers retries sent to any of three models: Claude Opus 4.8, Claude Opus 5, and Claude Opus 5.5. Those are the same three models that server-side fallback, the API's own retry mechanism, can use. Your gateway can therefore route a refused request to any of them and still fall under fallback credit, bearing in mind its beta status.